**Which tool handles a disconnect before any response has ended?**

Streaming error recovery does. If the connection breaks during the first request of a Claude turn, the response never reaches its end, and the end of a response is the only point at which a resumption token arrives. With nothing to resume from, the client uses the error recovery procedure of streaming messages. This holds even when the request enabled Resumable Messages, the Claude Platform beta for resuming turns.